The standalone Claude Science desktop app has separate organization settings for custom skills, custom connectors and memory, and the Claude Compliance API reports changes to them under separate types. A custom skills change is `claude_science_custom_skills_enabled`, a custom connectors change is `claude_science_custom_connectors_enabled`, and a memory change is `claude_science_memory_enabled`. All three use boolean or null values and arrive from `GET /v1/compliance/activities` as `updates` entries of a `ClaudeOrganizationSettingsUpdated` activity, for example:

```json
{
  "type": "claude_science_memory_enabled",
  "current_value": false,
  "previous_value": true
}
```